The Claude for Financial Advisors Contributor License Agreement (CLA), v2.2, leaves a Contributor's rights in their work with the Contributor, subject to one exception. Its wording is "You reserve all right, title, and interest in and to Your Contributions," apart from the license that the agreement grants. That license goes to Anthropic and to recipients of software distributed by Anthropic.